Two engineers at a real-estate company are building virtual home tours into their React Native app. One works on the server, the other on the phone client, and they disagree about who should produce the credential that lets a buyer enter a video call.

The partner-built Zoom plugin for Claude settles the division of work in its "React Native Video Sessions" use case. In the flow it describes, the credential is a Video SDK JWT (JSON Web Token), the backend signs it, and it is short-lived. Signing is the first step of the flow, so it falls to the server engineer. The mobile app's part comes afterward: it initializes the SDK provider and listeners, then joins the session with a tokenized config. The client engineer therefore writes the join step, while the signing of the short-lived token stays on the backend.